Turning on caching in a Claude API application may produce a time saving too small to observe. Adjusting a display setting may make the first text show up later, and reworking an agent loop may add seconds as well as remove them. These three cases illustrate a general rule about latency levers, the changes available for cutting wait time: no lever should be assumed to be free.